A podcast production tool uses a Claude Fable 5 agent to prepare show notes and episode titles. To make the app feel lively, the developer told the agent to post every step through `send_to_user`, the client-side tool that displays a message verbatim without ending the turn. Now producers scroll past forty lines like "checking the next file" to find the titles they must approve.

The tool is meant only for user-facing content: deliverables, progress updates with specific numbers, and direct answers. Narration and internal reasoning should stay out of it, because over-calling it for such content defeats its purpose. The developer removes the post-everything rule and puts this limit in the system prompt, alongside the instruction to call the tool for verbatim content:

```text
Use send_to_user only for user-facing content, not for narration or reasoning.
```

For routine progress, the model's own summaries are typically adequate.